An operations manager at a property company has an agent that drafts replies to tenants, and colleagues are asking to let it do more. He wants a sensible basis for deciding. Anthropic offered one in its October 14, 2026 announcement of OpenTelemetry traces on the Claude Platform: "Trusting an agent with more access starts with tracing its model calls, tool use, and MCP server calls." Its advice was to review the agent's traces, the step-by-step records of what it did, and then widen its access as it proves reliable. For the manager, that means having his team send the agent's traces to their observability tool, reading through the calls it made, and granting further access only once that record shows reliable behavior. The tracing feature was in public beta when announced.